**OTLP encodings and backends for `telemetry.forward_to`**

`telemetry.forward_to`, the list of telemetry destinations in the Claude apps gateway's `gateway.yaml`, accepts any OpenTelemetry-compatible backend as a destination. Exports use the OpenTelemetry Protocol (OTLP) over HTTP, and the gateway relays both of its encodings, protobuf and JSON. An internal collector and a vendor's OTLP endpoint can therefore each appear as an entry in the same list.